**Q: Our backend is Go and our sandboxes run on Modal. How much of the worker for Claude Managed Agents do we have to build ourselves?**

You have ready-made starting points on both counts. For self-hosted sandboxes (beta), the environment worker is the process that claims queued sessions and runs tool calls on your infrastructure. Prebuilt workers ship with the `ant` CLI and with the Python, TypeScript and Go SDKs, so Go is covered. Sandbox providers also publish their own platform guides, and Modal is one of them, along with Cloudflare and Daytona.

One platform differs. On Claude Models on Google Cloud (Anthropic managed), you write your own worker, which calls the Environments Work endpoints.